**Why some organizations see no balance**

In Claude for government, an organization with no self-managed seat tiers gets an explanation in place of a balance figure. So does an organization that shares its billing account (the funding pool in its tenant) with other organizations and does not manage that account. Using self-managed seat tiers, plus either managing the account or being alone on it, is what makes the Billing page show the account's available balance.